During a support shift at a company that builds contract-drafting software on Claude, Hana has two questions. Which customers has the company registered most recently, and what exactly is stored for the one customer who just wrote in?

The User Profiles API on the Claude platform answers each with its own endpoint. A user profile is the record that a platform registers for an end customer it serves.

```
GET /v1/user_profiles
GET /v1/user_profiles/{user_profile_id}
```

The first, List User Profiles, returns the profiles in the caller's organization, newest first by default, so Hana sees recent registrations at the top. The second, Get User Profile, retrieves a single profile by its ID so that she can check the details stored for it. She puts the customer's profile ID in place of `{user_profile_id}`.